**I assumed Anthropic's use of our encryption key is invisible to us once we hand over access. True?**

It's visible. After you attach a customer-managed encryption key (CMEK) to a Claude Platform workspace and the key takes effect, Anthropic's calls to the key appear in your cloud provider's audit log. Note the condition: the entries are tied to the key taking effect, so don't count on them the instant **Workspace settings updated.** appears.

For Google Cloud KMS, the record goes to Cloud Logging, and it depends on a setting on your side. Cloud KMS Data Access audit logs, both Data Read and Data Write, have to be on. They're off by default, so enable them before you start the setup.